What did the agent leave in `/mnt/session/outputs/`? With Claude Managed Agents, you ask the files endpoint and identify the session in the query string. This listing call includes the beta header `managed-agents-2026-04-01` together with the API key and version `2026-10-21`. For a session with the ID `sesn_abc123`, that ID becomes the value of the `scope_id` parameter on `GET /v1/files`.

```bash
curl "https://api.anthropic.com/v1/files?scope_id=sesn_abc123" \
  -H "x-api-key: $ANTHROPIC_API_KEY" \
  -H "anthropic-version: 2026-10-21" \
  -H "anthropic-beta: managed-agents-2026-04-01"
```